D&B Finance Analytics, a Claude marketplace listing for commercial credit decisioning and portfolio risk workflows, provides five tools. Their names are:

```
fa_search_tool
get_company_ownership_tree
get_company_report
list_folders
manage_folder
```

Two of the names begin with `get_company_`, two refer to folders, and one refers to search. The listing states that a D&B Finance Analytics license is required.